**`cc-plugin-you-should-know@builtin`**

`cc-plugin-you-should-know@builtin` identifies "You should know", one of Claude Code's built-in mods. It is a plugin built into Claude Code that shows notes about things you might have missed. It is off by default and requires Claude Code v2.1.287 or later. Run this at the Claude Code prompt to turn it on:

```text
/plugin enable cc-plugin-you-should-know@builtin
```

If `/plugin` doesn't list the mod, this command reports that the plugin isn't installed in this project or is blocked by your organization's policy.